An administrator wants to give Claude instructions for the sales channel in Slack and nowhere else. The change belongs in that channel's Claude Tag settings rather than in a Bundle, which is a named set of access such as connectors and repositories. The same advice applies when the instructions concern one workspace. If the administrator's team already works with Terraform, it can manage Claude Tag that way. Working through the Claude Tag API requires a Claude Enterprise organization, and the API is in beta.